**Briefing: Mizuho Financial Group's session at Code with Claude**

**The company's direction.** According to the session description published for Code with Claude on claude.com, Mizuho Financial Group is redesigning banking operations on the premise of AI. The description sets this apart from a narrower approach in which generative AI is used just for efficiency. In the Mizuho case as described, AI is the starting assumption for how banking operations are designed.

**The speakers and their subject.** Tatsuto Fujii and Kentaro Someya present the session. They walk through two things that they built: an architecture called the AI Oriented Architecture, abbreviated AIOA, and an agent platform. The description gives the purpose of that work as meeting "financial-grade governance and auditability."

**The examples.** The session includes real examples of moving beyond PoCs, short for proofs of concept, which are trial builds made to show that an idea can work. Four tools are named for these examples:

- Claude Code
- Skills
- MCP (the Model Context Protocol)
- a custom harness

**The viewpoints.** Two angles are represented in the session. One is the perspective of management, and the other is the perspective of the development floor. Both apply to the account of how Mizuho Financial Group took its AI work past the proof-of-concept stage.